Two summaries of one conversation, both written under custom instructions, can be based on different input. On a model with preserved thinking, one summarizer never sees the earlier thinking, while the other reads every part of the conversation along with that thinking. The one that omits it is threshold compaction. The one that includes it, with or without custom `instructions`, is on-demand compaction, the Claude API beta `compact-2026-09-04`.